Deduplicating by ID assumes each item has an ID, and on the live stream of a Claude Managed Agents session one kind of item breaks that assumption. Live previews arrive without one, leaving nothing to look up in or add to a seen-ID set. A dedupe loop therefore filters them out as its first step, ahead of any set lookup. In the TypeScript SDK the guard is a single line at the top of the loop over `client.beta.sessions.events.stream(session.id)` results:

```ts
if (!('id' in event)) continue
```